Attention built the surrounding system of its AI sales platform itself. According to Anthropic's case study, that system consists of the agent architecture, the orchestration logic, the CRM integrations and a routing system that connects across 200+ integrations. Claude serves as the reasoning engine within this architecture. Stewart White, Attention's VP of Growth, said that "Claude's reasoning capabilities are what make the intelligence layer exceptional."